**Resume: who can use it after a risk detection pause**

**Resume** appears on an agent's page in the console of a self-hosted Claude Managed Agents server. For an agent that risk detection paused, or that an administrator paused, only an administrator can resume it, so everyone else needs to ask one. A page with no **Resume** may mean that risk detection is off on the server. Possible reasons include `risk_detection.serve` being `false`, use of your own authorization service, or a server set up for several tenants.